A skill written for an agent can spell out what to do, or it can teach the agent how to think. Writing the second kind, "skills that teach agents how to think (not what to do)," is among the subjects covered in a Code with Claude session listed on claude.com, the one about teaching agents to learn from your team.